The Claude Code Analytics API is free for Claude Console organizations on the Claude API. It reports daily Claude Code productivity metrics for each user, and it belongs to the Admin API, so the organization needs access to the Admin API before using it. An organization admin then creates the Console Admin API key that requests carry.